Anthropic knowing of an MCP server or connector doesn't mean Anthropic has vetted it, so the label `"third_party"` is no endorsement in Inference hooks, a Claude Enterprise feature. The other labels separate tools the Claude API runs during the request (`"platform"`), tools Anthropic runs as part of the requesting application (`"application"`), and all remaining tools, typically run by the calling application (`"client"`). An unrecognized label may come with no other field and still needs a verdict, not an error. These labels are the values of `tool_info.type` in a tool call frame.